**Q: Can Content Studio tell me which of my posts are working?**

That is the purpose of `analyze-performance`, one of the skills in TechWolf's Content Studio plugin on the Claude marketplace. The listing says it analyzes engagement patterns across published posts to identify what works.

Three kinds of request call for it: reviewing performance, finding successful patterns, and optimizing future content. A question like "what do my best-performing posts have in common?" is a request to find successful patterns. Its material is content that has already been published. Drafting new posts is handled by other skills in the plugin, such as `write-linkedin-post` and `write-blog-post`.